Halfway through planning a wedding seating chart, an agent seems to have dropped reasoning that it worked out several calls earlier, yet the logs show no error. It runs on a self-hosted Claude Managed Agents server, so the developer checks `inference.thinking_binding` (`CMA_INFERENCE__THINKING_BINDING`).

The server can send a model's earlier thinking back with each call so that the model keeps its reasoning. This setting controls whether it sends the `thinking.block_binding` field and the `thinking-binding-controls-2026-08-01` beta. It is available with the `anthropic` and `bedrock` providers, where it defaults to `true`, and with `gateway` when `format: anthropic-messages` is used, where it defaults to `false`. Wherever it is off or unavailable, models that omit thinking text by default lose their earlier reasoning with no error. A planner routed through a gateway therefore starts with the setting off.